**From `InvokeModel` to a PHP class name**

A ticket reads: "Send Claude requests from our PHP backend over Amazon Bedrock's `InvokeModel` API." The API name settles the choice. `InvokeModel` belongs to the Bedrock integration labelled `bedrock-runtime`, and the Anthropic PHP SDK handles that integration with `Anthropic\Bedrock\Client`. One decision remains for the developer, which is how to build the object. Two static constructors are offered, `::fromEnvironment()` and `::withCredentials()`, and both are supported ways to create this client.